**Q: I'm adding a dropdown of effort levels to our internal Claude playground, and I put `adaptive` next to `high`. A reviewer flagged it. Why?**

Because `adaptive` belongs to a different setting. On the Claude API it is a thinking type, not an effort level. With adaptive thinking, Claude determines for each request whether to think before it answers. Effort levels such as `high` control something else: how many tokens Claude spends on the whole response, including how often and how deeply it thinks. Remove `adaptive` from the effort dropdown, and offer it in a separate control for the thinking type.